**Remote Control sessions in subfolders and workspace trust**

A Claude Code Remote Control session that starts in a subfolder of the directory served by `claude remote-control` handles project configuration as `claude -p` does in a never-trusted folder. For example, settings-file hooks are used, while `permissions.allow` rules from `.claude/settings.json` are not. The exception is when you have trusted that subfolder or the repository it belongs to.